A single `user` message that combines your own summary with the next instruction is a safe way to continue a Claude API conversation on a model with preserved thinking, such as Claude Fable 5.1. No turns are kept, so the request carries no earlier thinking blocks for the prefix check (the comparison of returned thinking with its conversation) to fail. Thinking produced from that point on is valid. In Python:

```python
history = [
    {
        "role": "user",
        "content": "Summary so far: testing starts March 3, 2026. Which day should the release go out?",
    }
]
```